**Indirect prompt injection: the carriers**

Indirect prompt injection reaches Claude through tool output that contains text from outside the developer's control. Tickets, emails, build logs and fetched pages are examples of such text. An attacker able to influence one of them might embed instructions that try to redirect Claude. The attack is possible with any tool on the Claude API, whether the result is returned at once or sent later as with async tools on the Messages API.